**Isn't the Provider dropdown on Claude's OpenTelemetry destination form just a label, like Name? I was going to pick whatever.**

**Provider** is more than a label, because it determines which fields the Claude Console shows. Select a listed observability platform and the form asks for that platform's own details, such as an API key, in place of **OTLP endpoint URL**, **Request headers**, and **Traces endpoint URL**. Choose **Custom** when your platform isn't listed, and supply the endpoint URL and headers yourself.

**Name** is the field you can skip. It's optional, and a value such as "Acme's observability platform" works if you want one.